# Troubleshooting Cowork after Claude Desktop v18.19841.1

These entries cover Cowork behavior that changed in the Claude Desktop release of 2026-12-01. The workspace is where Claude's commands run during a Cowork task.

**Every command fails after the workspace stopped unexpectedly.**
Before this release, Claude's next command started the workspace again. The release ended that behavior, and commands fail until the workspace starts. Send a message in a new task to start it.

**A script that imports `uno`, `unoserver` or `pyoo` no longer works.**
The tools in the workspace changed. Scripts with any of those three imports began needing `libreoffice-python` in place of `python3`, so switch the interpreter that runs them.

**A Word 2003 XML file appears as XML, or its conversion fails.**
Both outcomes were listed as possible results of the same change to the workspace's tools.

**`pnmtopng` can't be found.**
The Netpbm tools, `pnmtopng` among them, were removed from the workspace. A step that calls one of them has to be rewritten without it.

**An HTML, SVG or React file shows as code instead of a rendered result.**
For tasks on your computer, the release made some files of these types display as code first. Choose Show preview to see the preview. The change applied to some such files, not to all of them.

When several of these symptoms appear together, deal with a stopped workspace first. While it is stopped, commands fail whichever interpreter or tool they call.